**What a Claude Tag workspace disconnect leaves in place**

A workspace disconnect in Claude Tag deletes that Slack workspace's sessions, memory, and scopes, but several items stay. The Slack app remains installed, along with its installation credential, the token the app uses to read and post in the workspace, so a workspace admin can pair again. Bundles stay because they belong to the organization rather than to a workspace. Routines that members set up in one-to-one direct messages also stay, as does everything Claude posted in Slack.